**Update Google-Managed Data Controls**

"Update Google-Managed Data Controls" is the beta Claude API endpoint that changes a user profile's encryption key and storage bucket settings for Claude on Google Cloud's Agent Platform:

```
POST /v1/user_profiles/{user_profile_id}/providers/google/data_controls
```

It can turn a control (`cmek` for customer-managed encryption keys, `storage` for customer-owned storage) on or off, or change the key or bucket set for a region. Any control or region that the request leaves out stays as it is.